Two identifiers are needed when an application asks the Claude API for a server-written summary at a time of its own choosing. The beta header is `compact-2026-09-04`, and the parameter, set at the top level of the request, is `compaction`. An application that uses message threads cannot take this route, since the feature is unavailable with threads. The header and the parameter together identify compaction on demand, which is in beta.